**The Manual schedule option**

**Manual** is a schedule option for local scheduled tasks in Claude Code Desktop that attaches no schedule to the task. Such a task runs only when you click **Run now** on its detail page. The option is useful for saving a prompt that you trigger on demand. You can select it in the task's **Edit** form or in the full-page creation form.